A finance manager asks why the inventory agent paused for a person's approval on a promotional reorder instead of placing it, and whether the week after the sale was considered. The `forecasting` skill in the StockPilot workshop (Code with Claude 2026, W5) explains both. When promo lift is uncertain, it defaults to flagging for review over auto-ordering. Its reasoning is that the two errors differ: over-ordering on a promo is recoverable, while under-ordering means a stockout during peak attention. The skill also covers the aftermath. If the promo's end date is known, the forecast should account for the post-promo dip, so the channel isn't left overstocked the week after the sale ends.